**The helper has fewer tools than the main chat**

Daniel writes documentation for a hardware startup. He notices that a task he delegates in Claude Code can't do everything his main conversation can, although he never restricted it.

A Claude Code subagent starts from the built-in tools and MCP tools available in the main conversation, and two filters then narrow that set. The first filter removes a short list of tools, such as `AskUserQuestion` and `EnterPlanMode`, from every subagent. The second reduces the built-in tool set for subagents that run in the background. Background is the default, so Daniel's subagent passes through both filters unless it runs in the foreground.

Forks are the exception. A fork skips both filters and receives its parent conversation's exact tool pool. When a delegated task lacks a tool, Daniel checks which filter removes it and whether the subagent is running in the background.